**Q: For analytics I label every `stopped` workflow run "cancelled by agent". A teammate says that's wrong. Who's right?**

**A:** Your teammate. In Claude Managed Agents (beta), a workflow run's `workflow_run.status_ended` event can carry this `result`:

```json
{"type": "stopped"}
```

It appears when the agent stopped the run and also when the session was archived, and the event doesn't tell you which one happened. Those two shouldn't be treated as the complete list of causes either, so you can't infer "the agent did it" simply by ruling out an archive. A neutral label such as "stopped" matches what the event actually reports.